**Bare `/loop` and interval-only `/loop` in Claude Code**

A bare `/loop` runs Claude Code's built-in maintenance prompt, a default routine covering unfinished work, pull request upkeep and cleanup, at an interval Claude chooses dynamically after each iteration:

```text
/loop
```

Adding only an interval runs the same prompt on a fixed schedule:

```text
/loop 15m
```

A `loop.md` file, if one exists, replaces the built-in prompt. Dynamic intervals and the maintenance prompt require Claude Code v2.1.248 or later on Amazon Bedrock, Claude Platform on AWS, Google Cloud's Agent Platform and Microsoft Foundry, or when feature-flag fetching is off.